Finding a Claude Enterprise member by email and then signing them out of every device with a single credential takes two scopes: `read:members` for the lookup and `write:members` for the sign-out, which is a beta Admin API endpoint. The credential doesn't carry over to linked organizations, because `write:members` is valid only where the key was created, so each one needs separate setup by its own primary owner. Doing this in advance means the Enterprise Admin API key is ready when a device goes missing.